An answer that ends mid-sentence with no exception thrown is expected behavior for `client.beta.messages.toolRunner`, the beta tool runner in Claude's TypeScript SDK. It occurs when a turn produces only text, with no `tool_use` block, and reaches its token limit. The loop ends there, and the runner hands back the truncated text as its final message. That message carries the stop reason `max_tokens`.